Peak-to-gene linking, as described in the MultiVI reference of the bio-research plugin's scvi-tools skill, is a way to identify regulatory relationships in multiome data. It correlates the accessibility of ATAC peaks with gene expression, for peaks that lie near gene promoters. The values being correlated are imputed by the trained MultiVI model, one method per modality:

```python
rna_imputed = model.get_normalized_expression()
atac_imputed = model.get_accessibility_estimates()
```

The first call supplies the RNA values and the second supplies the ATAC values.